"What goes in `main` for the per-job container?" asks a Go developer at a company whose agent analyzes factory sensor logs. The agent runs on Claude Managed Agents (beta) with a self-hosted environment: Anthropic runs the agent loop, and the company's container executes the tools. A poller on the host claims each work item and starts a container for it.

The Go SDK entrypoint derives a context that is cancelled on interrupt or SIGTERM, then passes it to `HandleItem`. With an existing `ctx` and SDK `client`:

```go
ctx, stop := signal.NotifyContext(ctx, os.Interrupt, syscall.SIGTERM)
defer stop()

environments.NewEnvironmentWorker(client, environments.EnvironmentWorkerOptions{Workdir: "/workspace"}).HandleItem(ctx, environments.HandleItemOptions{})
```

`HandleItemOptions{}` stays empty because the IDs fall back to `ANTHROPIC_WORK_ID`, `ANTHROPIC_ENVIRONMENT_ID` and `ANTHROPIC_SESSION_ID`, and the per-session secret to `ANTHROPIC_WORK_SECRET`. The worker has no built-in signal handling, so `signal.NotifyContext` is what lets a stopped container upload changed memory store files before exiting.